# The three shapes of an Agent tool result in the Python Agent SDK

The built-in `Agent` tool lets Claude launch a subagent, a separate agent that handles a complex, multi-step task autonomously. In the Python Agent SDK, the tool's output is the dictionary found in `UserMessage.tool_use_result`. The SDK doesn't export a type for it, so application code tells the variants apart by reading the `status` key.

| `status` | Meaning |
| :- | :- |
| `"completed"` | The task finished. |
| `"async_launched"` | The task is running in the background. |
| `"remote_launched"` | Claude Code dispatched the task to a cloud session. |

A remote launch carries two identifying keys: `sessionUrl` is a link to the cloud session, and `taskId` identifies it.

The `completed` variant carries the most information, and three parts of it need careful reading.

First, a subagent can make its changes in an isolated worktree. When Claude Code kept that worktree, `worktreePath` tells you where it is. The companion key `worktreeBranch` names the branch, and it appears when Claude Code created the worktree with git.

Second, `resolvedModel` records the model the subagent started on. That value isn't always the `model` requested in the tool input, because `availableModels` or another override can change it. The field exists on Claude Code v2.1.174 or later.

Third, the token figures are narrower than their names suggest. Both `usage` and `totalTokens` describe only the subagent's final API request. A subagent that made many requests during its run still reports the numbers of the last one, so neither key measures what the whole run consumed.